Last winter a ski resort's app team honestly recorded that one of its security safeguards wasn't working, and then nobody was assigned to fix it. The team now wants a ticket opened whenever that kind of admission is made.

Security posture lets a person attest to a security control as Failed, and the Compliance API Activity Feed shows this with the status `control_failed`. Once the activities are stored in a security information and event management (SIEM) system, this sample rule, rewritten in the SIEM's query language, can prompt someone to follow up on the control:

```sql
type == "org_security_control_attestation_updated"
AND status == "control_failed"
AND actor.type != "system_actor"
```

Without the `system_actor` exclusion, extra tickets would appear. An automatic change, such as the attestation ending (`lapsed`), keeps the same `status` even though nobody attested again.